**Compartment ID for a Claude Enterprise organization**

*We're on Claude Enterprise and editing our AWS KMS key policy. I figured I'd have to gather a whole list of compartment IDs. Where do I get them?*

There's only one to collect: a Claude Enterprise organization has a single compartment ID, and you copy it from claude.ai. Under **Organization settings**, open the Data and privacy page at https://claude.ai/admin-settings/data-privacy-controls. Find your key in the **Encryption keys** section and copy the compartment ID from it.

A compartment ID is the value that goes into the optional condition on an AWS KMS policy for a customer-managed encryption key (CMEK), where it's matched against `kms:EncryptionContext:anthropic:compartment_uuid`. For the Claude Enterprise organization, that one ID is the value you fill in.